**Three Claude products, one advisor tool: where should I try it?**

*We have a computer use agent, an FAQ widget, and a playground where customers pick their own model.*

Start with the computer use agent. The advisor tool (beta) lets a faster executor model consult a higher-intelligence advisor model for a plan, and it suits long-horizon agentic work where most turns are mechanical but an excellent plan is crucial. Coding agents and multistep research pipelines belong in the same group.

Your other two products are weaker fits. Single-turn Q&A such as the FAQ widget leaves nothing to plan. In a pure pass-through model picker, users already choose their own cost and quality tradeoff. A third weak fit is any workload in which every turn needs the advisor model's full capability.